**Q: Claude Desktop on third-party (3P) launches fine and shows the home screen, but no chat, task, or Code session will start. Where do I begin?**

When Claude Desktop on 3P opens normally but chats, tasks, and Code sessions fail to start, check two things. The first is a failed download. The app fetches its VM workspace bundle and the Claude CLI binary (the agent helper) from `downloads.claude.ai` whenever the device lacks the versions it needs, and messages such as **Couldn't download Claude's workspace** or **Couldn't download Claude Code** point there. The second is the endpoint security software on the device. A configuration that wasn't read looks different: it brings up the standard claude.ai sign-in screen instead of the home screen.